A volunteer coordinator at an adult literacy center has been asked to gather "whatever the director needs" for the yearly report to funders, which will be drafted in Claude. Her shared drive holds dozens of files, and she wants to know which ones matter.

To write an impact report, Claude needs uploaded spreadsheets (XLSX files, for example), databases or documents that contain program metrics. These typically include:

- participant enrollment and demographics
- attendance or engagement tracking
- pre/post assessment scores or skill development measures
- volunteer or staff hours
- program satisfaction surveys
- financial data: revenue sources, expenses and cost per participant
- qualitative feedback from participants or families

She collects the files in these categories and uploads them to the conversation. This raw data is what allows Claude to analyze outcomes, identify patterns and build its narrative around real results.